One raw frame takes 345,600 bytes at 640×360 and 3,110,400 bytes at 1920×1080. The smaller total, for 360p, splits into 230,400 bytes of luminance (Y) and 57,600 bytes for each of the two chrominance planes (U and V). The larger total, for 1080p, splits into 2,073,600 bytes of Y and 518,400 bytes for each of U and V. These numbers describe the YUV420 (I420) format, as tabulated in the Zoom plugin's Raw Video Capture example for the Zoom Video SDK.